**I've upgraded the SDK already and the Managed Agents client on Bedrock still can't get my role's credentials. My profile is called `dev-agents`. What's next?**

Upgrading was the right first step. The fallback for Claude Managed Agents on Amazon Bedrock (beta) is to load the profile's credentials into your shell with AWS CLI version 2:

```bash
eval "$(aws configure export-credentials --profile dev-agents --format env)"
```

Then run your program from that shell. Two effects are worth remembering. The exported credentials take priority over `AWS_PROFILE` in that shell, so that variable no longer picks the credentials there. When the credentials expire, you need to run the command again and also restart your program.